**I'm new to the Plugins API. What fields does one share record contain?**

There are four: `type` (always `plugin_share`), `plugin_id`, `target` and `granted_at`. A share records who the owner of a member-owned plugin in a Claude Enterprise organization has shared it with. This one goes to a single named member:

```json
{
  "type": "plugin_share",
  "plugin_id": "plugin_01Mr2wP7sU3aJ8vX5cY6nS9t",
  "target": { "type": "organization_member", "user_id": "user_01WCz9BvGLdMYRUMmcAxMWvW" },
  "granted_at": "2026-08-20T15:12:00Z"
}
```

Read `granted_at` carefully. It is when the share was given, but if the owner later changes the share in claude.ai, it becomes the time of that change. You retrieve these records with `GET /v1/organizations/plugins/{plugin_id}/shares`.